A ferry operator's developer has just set up a route from a Claude agent to the timetable MCP server in the company's private network. An ID and a domain are on screen, so she tells her team it is live, yet nothing reaches the server.

With MCP tunnels on Claude Platform (research preview), clicking **Create tunnel** in the Claude Console provisions the tunnel but establishes no connectivity. Two more things must happen:

1. The tunnel stack, the software you run inside your network with Helm or Docker Compose, dials in using the tunnel token.
2. A CA certificate is registered on the tunnel. Anthropic verifies the inner TLS connection to your proxy against it.

With programmatic access, the stack fetches the token and registers the certificate itself. In the manual flow she does both, using the tunnel's detail page. A tunnel with no active certificate cannot accept connections.